**Checking the Tray.ai listing against a team's questions**

A team looking at Tray.ai, a workflow automation plugin in the Claude marketplace, can match its questions to what the marketplace listing states.

**Is our kind of work covered?** The plugin lets users build and automate workflows (business processes made of steps) across marketing leads, sales opportunities, orders, renewals and reporting. A team that handles renewals, or one that prepares reports, will find its area named directly. Work outside those five areas is not ruled out, because the listing adds "and more", but it does not say which other areas are included.

**Can the team see what has been automated?** The listing says that it can. It credits Tray.ai with centralized management, audit trails and governance controls, and says that these "give your team visibility and oversight across all automations." An audit trail is a reviewable record of activity. Since the claim covers all automations, it would apply equally to a workflow for orders and to one for sales opportunities.

**Which tools come up on the listing?** Two are named: `ct_log_activity_df0b4e00` and `ct_log_activity_write_c959ec6c`. Both begin with `ct_log_activity`, and the second adds `write` before its suffix. The listing gives these identifiers without explaining their inputs or behavior.